**An error from /model in Claude Code and a shorter model picker**

A Claude Enterprise member types this command in the Claude Code CLI, naming a model that is disabled for them, and gets an error:

```
/model <disabled-model>
```

That model is also absent from the model picker, and the effort menu may end early, at the cap the role sets. All of this is the intended result when the organization has configured model access in its custom roles, the organization-defined roles that govern members set to "Custom."